`inferenceFoundryBaseUrl` is a string key in Claude Desktop on 3P, available since version 2.110.0 and labeled **Azure AI Foundry base URL**. It takes the full base URL, path included, of a gateway or proxy in front of Microsoft Foundry, and it replaces the default `https://RESOURCE.services.ai.azure.com/anthropic`. Point it only at a gateway or proxy that you run. Requests sent there carry the credential the app would send to Foundry: the user's Entra ID token, the API key or the output of the credential helper script.